**AgentMail: an email address that belongs to the agent**

AgentMail is a plugin listed in the Claude marketplace. It gives an agent an email address of its own, kept separate from the user's mailbox. The listing names four things the agent can do with it: create inboxes, send and receive email, automate email workflows, and create accounts with AgentID.

The plugin is made up of six components: `agent-email-patterns`, `agentid`, `agentmail`, `agentmail-cli`, `agentmail-mcp` and `agentmail-toolkit`. Two of them bear directly on the idea of an agent holding its own address.

The first, `agent-email-patterns`, deals with design. It covers architecture patterns for AI agents that communicate over email. Its topics include why agents need dedicated inboxes rather than human email accounts, the tradeoffs among infrastructure and providers, and the one-inbox-per-agent pattern.

The second, `agentid`, puts the dedicated inbox to work as an identity. It creates accounts for an agent at third-party services with AgentID, and the identity used for those accounts is an AgentMail inbox. The component can also show where each inbox already has an account.

These two components address different questions. Someone deciding how agents should be assigned inboxes is working in the territory of `agent-email-patterns`. Someone whose agent already has an AgentMail inbox and now needs an account at an outside service is working in the territory of `agentid`.